An architect, Nadia, linked her email to her Claude account for a project that has now ended. She still wants help with her calendar but no longer needs help with email, and she would like to know what Claude does with these links in the meantime.

In Claude Tag, those links are called connectors, and a direct message (DM) with Claude runs on her own Claude account with her own connectors. Claude uses her connectors only for what she asks. She can also disconnect any of them, and the place to do it is her Claude account's connector settings.

Nadia opens those settings, disconnects email, and leaves the calendar connected. When she asks Claude in the DM to change a calendar entry, she reviews it first, because anything Claude does in her tools is done under her name.